**How can I get Claude to learn our firm's slide layouts when using the finance plugins in Cowork?**

Use the `/ppt-template` command:

```
/ppt-template
```

Its purpose is to teach Claude your firm's branded PowerPoint layouts. The command is one of the ways to tailor Anthropic's open-source financial services plugins, which are intended as starting points for each firm to adapt. The other customizations are made by editing the plugins' Markdown and JSON files directly, with no code required: adding your terminology, processes, and formatting standards to skill files, swapping or adding MCP connectors for your data providers, and adjusting workflow instructions.